# Field guide: what the Claude Code terminal screen tells you

Releases 2.1.259 and 2.1.260 of Claude Code added several on-screen signals. Each entry describes what appears and how to read it.

**A panel of changes beside the conversation.** This is the diff panel, added in Claude Code 2.1.260 (September 3, 2026). It belongs to fullscreen mode, shows uncommitted changes while Claude edits, and is toggled with `/diff`.

**An emptied transcript in fullscreen mode.** The same release changed `ctrl+l` and `cmd+k` to clear the transcript view like a terminal `clear`. Scrolling up shows the earlier messages.

**A reason attached to a cache miss.** Version 2.1.260 put a likely cause for prompt-cache misses into the status line's `prompt_cache` field and into the output of `/cost`. A miss might be attributed to tool definitions that changed, to a system prompt that changed, or to idling past the TTL, which is the cache's time to live.

**`MR !N` in a collapsed tool summary.** The label marks a GitLab merge request. Claude Code 2.1.259 (September 2, 2026) added recognition of these `glab` commands:

```text
glab mr create
glab mr merge
glab mr close
glab mr reopen
glab mr note
glab mr update
```

Besides producing the `MR !N` label, these commands refresh the MR badge in the footer.

**A message that `/install-github-app` is GitHub-only.** This appears when the command is run inside a GitLab repository. Version 2.1.259 improved the command to explain the restriction there and to point to the GitLab CI/CD docs.